**Claude Token Count API on Google Cloud and Microsoft Foundry**

The Claude Token Count API ("Count tokens in a Message") reports how many input tokens a Message contains, including tools, images and documents, without creating the Message. It can be called through Google Cloud (Anthropic managed) at `claude.googleapis.com`, through Microsoft Foundry at `$ANTHROPIC_FOUNDRY_RESOURCE.services.ai.azure.com`, and through Google Cloud (Google managed) at `aiplatform.googleapis.com`. Each of these routes has its own URL and its own authentication setup: the two Google Cloud routes send a gcloud access token as a bearer token, and Microsoft Foundry sends an `api-key` header.